**Questions and answers: contacts and notes in the Fastmail MCP server**

*What is the Fastmail entry in the Claude marketplace?*
It is an MCP server for Fastmail customers and accounts. MCP, in Fastmail's description, is an open standard for how AI clients talk to external data and tools. Through this server, Claude works against a user's real Fastmail account.

*Does the server handle only email?*
No. The listing shows 24 tools, and besides email they cover calendars, contacts and notes, among other things.

*Which tools work with contacts?*
There are four. Two are search tools, `search_contacts` and `search_org_contacts`, and the other two are `create_contact` and `delete_contact`. One of Fastmail's sample requests for Claude involves this area: "find my dentist's address in my contacts."

*Which tools work with notes?*
Five tools have notes as their subject. They are `create_note`, `add_to_note`, `read_note`, `search_notes` and `delete_note`.

*Are there tools that fit none of the four main areas?*
Two tools in the listing fall outside the email, calendar, contact and note groups. Their names are `list_identities` and `set_memo`.